The treasurer of a community choir cut the allowance for an agent that is reorganizing the sheet-music database. The run began with a $50.00 ceiling, has used $12.00 at list prices, and may now go only to $30.00. The volunteer developer assumes a ceiling can only move up and is about to restart everything.

No restart is needed. In Claude Managed Agents (beta header `managed-agents-2026-04-01`), the spend cap of an existing session can be lowered as well as raised. The condition is that the new `max_list_cost` exceeds the list cost the session has already consumed. Here $30.00 qualifies, while $12.00 or $10.00 would not. The developer sends this body, with the amount in cents, as a cURL request to `POST https://api.anthropic.com/v1/sessions/$SESSION_ID`:

```json
{ "budget": { "type": "limit", "max_list_cost": { "amount": "3000", "currency": "USD" } } }
```